Step 0 of the p5.js implementation in Anthropic's algorithmic-art skill (anthropics/skills repository) is titled "Read the template first". Before writing any HTML, Claude is told to open `templates/viewer.html` with the Read tool and to study its exact structure, styling and Anthropic branding. The skill says to use that file as the literal starting point for the interactive viewer and not merely as inspiration. It sums up the rule this way: "The template is the foundation. Build on it, don't rebuild it."